Domain filtering on Claude's web-accessing server tools (tools the API runs, such as web search) uses two fields of the tool object, `allowed_domains` and `blocked_domains`. They determine which domains Claude can reach. A single request may carry one of them but never both. Each entry is written without `http://` or `https://`:

```json
{
  "type": "web_search_20250305",
  "name": "web_search",
  "allowed_domains": ["example.com", "docs.python.org"]
}
```